Waiting for the host is shown as `MEETING_STATUS_WAITINGFORHOST` in the Zoom Meeting SDK for Linux, and having no meeting as `MEETING_STATUS_IDLE`. A connection in progress is `MEETING_STATUS_CONNECTING`, a renewed attempt is `MEETING_STATUS_RECONNECTING`, and being in the meeting is `MEETING_STATUS_INMEETING`. Failure and the end of the meeting appear as `MEETING_STATUS_FAILED` and `MEETING_STATUS_ENDED`. According to the partner-built Zoom plugin's Linux reference, these states are values of the type `MeetingStatus`.